Typing the workspace's friendly name, `front-desk`, into the sign-in request of a hotel concierge bot produced a `400`. Deleting the field to get past that error produced a `401` instead.

Each result matches one way that `workspace_id` can break a Workload Identity Federation (WIF) token exchange on Claude Platform, where an identity provider's JWT is traded for a short-lived token under a federation rule. A value that is neither a well-formed `wrkspc_...` ID nor the literal `default` returns `400 invalid_request_error`, and the message names the expected format. Leaving the field out returns `401 authentication_error` when the rule is enabled for all workspaces or for more than one, as this hotel's rule is. Send the workspace's `wrkspc_...` ID. The literal `default` works for the organization's Default Workspace but is deprecated in favor of that workspace's ID.